# Questions and Answers on Zoom API Rate Limiting

These answers reflect the REST API rate-limits reference bundled with the Zoom Plugin, a partner-built Claude plugin in Anthropic's knowledge-work-plugins GitHub repository.

**Why does Zoom limit requests, and does each app get its own quota?**
Zoom enforces rate limits to ensure fair usage. The allowance belongs to the account and is shared by all apps on it, and its size varies with the account type and the endpoint category.

**Which endpoints fall into which category?**
The reference gives examples for three categories. Heavy includes Get Daily Usage Report and List Devices. Medium includes Create Meeting, Get Past Meeting Participants, List All Recordings, List Meetings and List Webinars. Light includes Add Meeting Registrant, Get A Meeting, Get Meeting Recordings, Update A Meeting and Delete Meeting Recordings.

**How can an app see its category and remaining quota?**
Four headers arrive with every API response. A normal one looks like this:

```
X-RateLimit-Category: Medium
X-RateLimit-Type: QPS
X-RateLimit-Limit: 60
X-RateLimit-Remaining: 55
```

The category is Light, Medium, Heavy or Resource-intensive. The type is `QPS`, meaning per-second, or `Daily-limit`. `X-RateLimit-Limit` is the most requests that the current window allows, and `X-RateLimit-Remaining` is how many are left, here 55 of 60.

**Are there limits on simultaneous requests?**
Yes. Lock-key limits govern concurrent operations on user resources. When several DELETE requests target the same userId, only one is allowed concurrently. While a POST to `/v2/users` is in progress, GET, PATCH, PUT and DELETE are blocked. The error looks like this:

```json
{
  "code": 429,
  "message": "Too many concurrent requests. A request to disassociate this user has already been made."
}
```